Fatima is retiring an old provisioning system at a media company. She removed its create-a-machine item from Claude Desktop on every laptop and assumes that nothing can reach the old machines now, so she plans to delete them and reuse their names.

Removing the item isn't enough. After an `sshHostCommands` entry (the setting that has Desktop run a tool to create a machine for Claude Code over SSH) is removed, or its `id` is changed, the sessions on its machines remain. Desktop can still connect to those machines, and it can do so with nobody at the computer.

Each user still has to archive their own sessions. Fatima asks everyone to archive, from the sidebar, each session whose details panel shows one of the old hosts, leave it archived, delete remaining SSH connections to those hosts, and restart Desktop before she deletes anything.